Last week a procurement analyst worked through a supplier comparison with Claude, and today she keeps pasting pieces of it into a new conversation by hand. Her company runs Claude Desktop on third-party (3P), the deployment that keeps conversations on the device and sends inference requests to the organization's configured provider.

She can simply ask about the earlier work. Claude can read her other chats and tasks on that device without asking first, using either a search or a list of tasks. Whatever Claude reads becomes part of the current conversation, so it goes to the inference provider too.

Two limits apply. Neither the search nor the list of tasks reaches Code sessions, so she still has to supply anything from those herself. Before Claude Desktop 19.56994.0, there is no search, and Claude has only the list of tasks.